Paying for more tokens without getting better results from Claude Opus 5 can trace back to a prompt that requests checks the model performs anyway. Claude Opus 5 reviews its work unprompted and repairs the mistakes it finds. A line like "use a subagent to verify" or "re-verify before responding" piles more checking on top of that. So do "include a final verification step for any non-trivial task" and "double-check your answer." Deleting these lines is the remedy, and the problem they cause is known as over-verification.